# Questions and answers: `"dynamic"` skills versus listed files in MCP

These answers cover SEP-2640, the MCP Skills Extension proposal (created 2026-04-23, Final, with the current MCP specification taking precedence for later changes). A skill entry's `resources` is either an array of `{uri, digest, size}` items or the string `"dynamic"`, which a server uses when generated content prevents it from publishing stable digests.

**How does a host enforce size limits in each case?**
With an array, the entry is enough. The host counts items against 512 and sums `size` against 16 MiB before fetching anything. If it turns the skill down for that reason, it SHOULD explain why to the user instead of letting a later read fail silently. A `"dynamic"` entry has nothing to count. A host that chooses to load such a skill measures what it actually retrieves against the 16 MiB total and MAY stop loading on reaching it.

**Is anything checked on a dynamic skill's `SKILL.md`?**
Yes. The file cannot be digest-verified, but the frontmatter comparison still applies. For any entry obtained from `skills/list` or `skills/get`, the host MUST parse the fetched file's YAML frontmatter and match it field by field against the entry's `frontmatter`. A discrepancy is handled like a digest mismatch, and the skill MUST NOT be loaded. The purpose is that the model receives what the user approved from the listing.

**Does an array with matching digests make a skill safe?**
No. The hashes are unsigned and come from the same server as the files, so a match establishes consistency between the two and nothing about trustworthiness. An intermediary such as a gateway could alter the listing and the content in one step. Hosts MUST NOT rely on a digest match as a security boundary.